Two things come together when an API call reaches a workspace on Claude Platform on AWS. The caller states the target workspace in a request header, `anthropic-workspace-id`. Access is then granted or denied by identity and access management (IAM) policies that name the workspace by its ARN, the Amazon Resource Name. Signing in to the Claude Console differs, because the session spans the entire organization and IAM checks are bypassed on some of its pages.